Not every setup affected by the limited-sandbox rules involves a foreign key or a script that manages resources. What a team chooses to run inside the sandbox counts as well. In Claude Managed Agents (beta), the Claude API refuses some calls from cloud sandboxes whose networking is `limited`, and one arrangement where this matters is running a self-hosted worker in such a sandbox. Teams with that arrangement should find the affected calls and relocate them outside it.